Anthropic accepts feedback by email on the safety measures it applies to Claude, such as detection models and safety filters, and it encourages users to send any feedback they have. The invitation covers two subjects: the measures themselves and how Anthropic explains them to users. Anthropic says this feedback will play a key role in helping it improve its safety systems.